**How much does the approver really know?**

A catering company has staff approve Claude's actions on a wholesaler's website and in a desktop invoicing program. The owner asks whether a "yes" guarantees that the action does what the staff member expected.

It doesn't. In the browser and computer toolsets, in beta in Anthropic's Python and TypeScript SDKs, `confirm` is the callable that approves or refuses each call, and its view is limited. A browser approval rests on the driver's last state report. The page can change after that report, and the SDK doesn't check it again before running the call.

For a computer call, `confirm` receives the tool and its input, never the screen. A `left_click` at some point could be harmless or could send an invoice, and the input can't show which. The developer should pick the tools needing approval according to the applications Claude can reach.